Four audiences need four different AI learning journeys in a retail company: executive leadership, middle management, frontline teams, and finally power users and champions. The reason given for covering all of them is that success with AI scales only when deep capability is developed in every role of the organization. This four-part division appears in Anthropic's Enterprise AI Transformation Guide for Retail, in the step on scaling impact after successful pilots.